**After clinical-note-extract runs, where do the warnings end up, and what kinds are there?**

Look below the review table, where the skill tells Claude to give a bullet list labeled Flags. In the clinical-note-extract skill, part of the healthcare plugin in Anthropic's anthropics/healthcare repository, that list covers four kinds of item: range violations, unvalidated codes, conflicts and the long-note caveat. Two of these have matching marks in the table's status column. A numeric value that is out of bounds shows `⚠ range`, and a code-typed field for which MCP was unavailable or found no match shows `⚠ unvalidated`. The flags list sits alongside the completeness line and the offer to write files.